# Flashcards: settings for a new Claude Developer API key

A Developer API key is the secret that lets code call the Claude API. These cards cover choices made after clicking **Create key** in the Claude Console. Cover each back, answer aloud, then check.

**Front:** The dialog shows other ways to connect and no name field. What do you click?
**Back:** Click **Somewhere else**. You can then name the key and choose its settings.

**Front:** What does **Linked account** control?
**Back:** It controls who the key acts as, and so which of three key types you get.

**Front:** Which entry produces a personal key?
**Back:** Your own name, shown with **(you)** beside it, produces one.

**Front:** Who may choose a service account, and what results?
**Back:** Only organization admins may choose one, and the result is a service account key.

**Front:** What does **Not linked** create, and when should you avoid it?
**Back:** It creates a legacy workspace key. Avoid it for any new integration.

**Front:** Your app runs in exactly one workspace. What is the **Scope**?
**Back:** Choose that workspace, since **Scope** is the workspace the key works in.

**Front:** Your app must reach several workspaces with the same key. What is the **Scope**?
**Back:** Choose **Organization**.

**Front:** What extra duty comes with an **Organization** scope?
**Back:** Each Claude API request made with the key has to say which workspace it is for.

**Front:** How does a request say that?
**Back:** It names the workspace in the `anthropic-workspace-id` header.